Assigning Claude tasks from a phone, with Claude continuing to work in the cloud while the user's laptop is closed, depends on the plan. Anthropic's Claude product overview page says that it is available automatically on four plans: Pro, Max, Ultra and Team. Enterprise plans are treated differently, in that they can opt in.